**Q: We run everything as overnight batches and never see HTTP errors. Can I tick "preserved thinking OK"?**

Not on that evidence. The Message Batches API returns 200 whether or not a request gets the preserved-thinking check's error (the check that a replayed `thinking` block still matches the system prompt, tools and messages before it). A 200 therefore shows neither that the check passed nor that it wasn't enforced.

To prove the enforced path, run the probe script's self-test, which mints a thinking block, replays it unchanged, then replays it with the first user message edited:

```text
python3 drop_block_probe.py --self-test --model <the target model id> --yes --mode error
```

Expect the 400 on the edited replay. Use a test key, never production traffic. The three short requests are billed at the model's normal rates.